# Design note: wrapping Update Session in an internal client

**Scope.** Our client needs one function that modifies an existing session in Managed Agents, which is in beta in the Claude API. The endpoint is Update Session. It uses the POST method on `/v1/sessions/{session_id}`, so the function takes the session's ID as a string and places it in the path.

**Inputs.** The request body has five optional parameters: `agent`, `budget`, `metadata`, `title` and `vault_ids`. The function exposes the first four. It leaves out `vault_ids`, the array of `vlt_*` vault IDs to attach to the session, because the API does not support that parameter yet and rejects requests that set it.

**Omitted versus null.** The function serializes only the arguments that the caller passed. For `budget`, the session's enforced spend ceiling, the difference is large: omission preserves the budget, while `null` removes it, and a removed budget cannot be re-added.

**Local validation.** A `title` is the session's human-readable name and may be a string or null. The function refuses strings shorter than 1 character or longer than 500 before calling the API.

**Output.** On HTTP 200 the function returns the `BetaManagedAgentsSession` object from the response. We expect these fields, grouped by how our code uses them:

- Identity: `id`, `type` (the value `"session"`), `title`, `metadata`
- Configuration: `agent`, `async_tools`, `budget`, `environment_id`, `deployment_id`, `resources`, `vault_ids`
- State and accounting: `status`, `stats`, `usage`, `outcome_evaluations`
- Timestamps: `created_at`, `updated_at`, `archived_at`

The presence of `vault_ids` in the response does not make it settable through Update Session.